**Worked Example: Reading Section's Return on AI Spending**

Section, an AI workforce transformation company with 25 people, gave Anthropic a short account of what its AI tools cost and returned. The figures below come from Anthropic's customer case study, and the savings are Section's own estimate.

**Reported inputs**

- Spending was about $20K per year on AI accounts for the whole team. That sum includes Claude but is not limited to it.
- Adoption stood at 82% of team members using Claude, against a 5% benchmark for the overall workforce.
- Half of the team achieved productivity gains of at least 10%.
- Section estimated its savings at $150-200K a year, or 1-2 headcount.

**Step 1: cost per person.** Dividing $20K by 25 people gives roughly $800 per person per year.

**Step 2: capacity gained.** Half of 25 is 12.5 people, and a 10% gain across them equals about 1.25 people's worth of work. That result falls inside Section's stated range of 1-2 headcount.

**Step 3: savings against spending.** The low estimate of $150K is 7.5 times the $20K outlay, and the high estimate of $200K is 10 times. The results of these three steps are arithmetic on Section's numbers and were not reported by the company.

**A separate indicator.** COO Taylor Malmsheimer also pointed to the business model: "We'll 8X the number of employees we upskill this year, yet we're spending less on delivery and administration costs than we did last year." The 8X figure was a projection for the year in which Malmsheimer spoke.